Tomasz is new as an admin at a media company. He wants one overview of a product team that uses Claude in chat, in Cowork and in Claude Code, and he isn't sure the coding work can be part of it.

The overview he is after is a smart report, the Claude Enterprise feature that shows what a team gets done with Claude and what it costs. Whether it can reach the coding work depends on one condition. If an organization has zero data retention for Claude Code, its smart reports can cover chat and Cowork, but not Claude Code. Tomasz should find out whether his company has that arrangement before he picks the products to include. If it does, the team's report is still possible, with Claude Code left out.